**Java: compaction paused, but the block's content is `Optional.empty()`. Did my SDK drop the text?**

Nothing was dropped. With `pause_after_compaction` enabled on the `compact_20260112` edit (threshold compaction, beta in the Claude Messages API), the API pauses whether or not it managed to write a summary. When it wrote none, the `compaction` block still arrives, but its `content` is `null`, which the Java SDK represents as `Optional.empty()`.

The other SDKs show the same state differently: Python gives `None`, Ruby gives `nil`, and Go gives `""`. In C# and Go the field is named `Content`.

Check for this before trimming any history. With no summary to stand in for the earlier conversation, continue with your original messages.